Priya maintains four small services and has run Claude Code in the CLI for months. When she opens the list of past conversations, dozens of finished experiments sit above the two she still needs, and she scrolls past them every morning.

The list she is looking at is the session picker, opened with `claude --resume` or with `/resume` inside a session. It can archive sessions, which hides them from view. Priya first checks the keyboard hints in the picker, because archiving is offered only when `ctrl+e` is shown there. If it is, she highlights a finished session and presses `Ctrl+E`.

Should she need one of those conversations again, she presses `Ctrl+S` to make archived sessions visible, highlights the one she wants, and presses `Ctrl+E` once more to return it to the normal list.